**Asking the reviewing lawyer a question inside the review**

A deal owner reading an NDA review may run into a case that the review never addresses and want an answer from the lawyer. Claude Docs handles this through comments, once the author has shared the doc with edit access. The deal owner highlights the passage in question and clicks Comment. Before posting, they uncheck Send to Claude, which makes the comment a question for the review's author.